**Decision guide: controlling context size in the computer-use-best-practices demo**

A computer-use run adds a screenshot on almost every turn, and that history is re-sent with each API call. Anthropic's computer-use-best-practices demo (claude-quickstarts repository) offers several controls for this.

**Which pruning strategy fits?** The `image_prune_strategy` field takes three values.

- Choose `"interval"`, the default, to bound screenshot history while keeping prompt caching effective. It holds the request prefix stable for `image_prune_interval` turns.
- Choose `"none"` to keep every screenshot.
- Choose `"simple"` to keep the last N images. The README calls this option cache-hostile, because the prefix changes every turn once N is exceeded.

**Should the server summarize old context?** With `enable_autocompaction` at its default of `true`, the demo uses the server-side `compact_20260112` feature. When input tokens pass `autocompaction_trigger_tokens`, the server summarizes the older part of the conversation. It is applied only on supported models (Sonnet/Opus), and it is a first-party-only beta feature.

**Are you on Vertex or Bedrock?** Those providers limit request-body size, while the first-party API has no such cap. The demo's image pruner watches the serialized message list against a conservative threshold, 11 MB for Bedrock and 18 MB for Vertex. Going over it forces a prune to `cfg.image_prune_min` images and restarts the interval cycle, so later turns start small.

**How do you measure the result?** Leave `print_usage` at `true`, its default, and read the per-turn `[usage]` line for token counts and cache efficiency. To run the comparison on an older or beta model outside the built-in enum, add its ID to `extra_models` (empty, `()`, by default) so that `--model` accepts it.